**On which Claude models can I count on between-call reasoning landing in thinking blocks?**

In the Claude API, reasoning between tool calls always appears in thinking blocks on these models:

- Claude Fable 5.2, Claude Fable 5.1, and Claude Fable 5
- Claude Mythos 5.2, Claude Mythos 5.1, Claude Mythos 5, and Claude Mythos Preview
- Claude Opus 5.6, Claude Opus 5.5, Claude Opus 5, Claude Opus 4.8, and Claude Opus 4.7
- Claude Sonnet 5.6 and Claude Sonnet 5.5

This tells you where the reasoning goes when there is some. It doesn't promise a block on every request, because a request that only processes tool results can skip thinking altogether.